**Can I just cite my one-off calculation in the write-up?**

*While tuning a Claude app against its eval, I threw together a script measuring answer length. By that measure v2 beats v3, which reverses my pick. Is mentioning it in the summary enough?*

No. A side calculation that changes the winner has to become a real metric before you recommend anything. Stop the hill-climbing loop and work through four steps:

1. Put the metric in the runner's grader, so each result row includes it.
2. Declare it under `metrics` in `_state.json`.
3. Re-grade the variants you already ran, in place, so all of them are compared on the same terms.
4. Rebuild both the report and the status table.

Make the recommendation only after the rebuild.